**Q: How do I get my stuff out of the old Claude Science app and into Claude? I'm on an Enterprise plan, if that matters.**

Go to claude.ai/move-claude-science, and do it on the computer where you used the standalone Claude Science app. That page moves your projects, chats, files, and project memory into Claude. Your plan does matter. According to Anthropic's December 15, 2026 instructions, an admin may need to allow moving your work first on Team and Enterprise plans, so check with yours. Users on Pro, Max, and Ultra plans can move their work at any time.